A deployment name identifies which Claude deployment in Microsoft Foundry handles a request. By default it equals the model ID, so a Claude Opus 5.6 deployment is called `claude-opus-5-6` unless you chose a custom name in the Foundry portal. Pass it in the `model` parameter, written `Model` in C# and Go. This Python example uses the default name:

```python
from anthropic import AnthropicFoundry
from azure.identity import DefaultAzureCredential, get_bearer_token_provider

token_provider = get_bearer_token_provider(
    DefaultAzureCredential(), "https://ai.azure.com/.default"
)

client = AnthropicFoundry(
    resource="example-resource",
    azure_ad_token_provider=token_provider,
)

message = client.messages.create(
    model="claude-opus-5-6",  # deployment name
    max_tokens=1024,
    messages=[{"role": "user", "content": "Hello!"}],
)
print(message.content)
```